**Which Claude Code skills stopped needing approval**

Having no additional permissions or hooks became enough for a skill to be allowed in Claude Code with no approval step. Someone whose skill added neither saw it go through without being asked to approve it. This behavior dated from January 23, 2026, and the release that introduced it was Claude Code 2.1.19. Running `claude --version` shows which version is installed.